After registering an endpoint for Claude API organization webhooks (beta), you might look for a way to send a sample key or bucket notification. None exists for these types. Your key management service has to actually refuse Anthropic's use of a customer-managed encryption key before `external_key.failed` or `external_key.recovered` can follow. Likewise, only Anthropic's daily check on a customer-owned storage bucket sets off `external_storage.failed` and `external_storage.recovered`.